A backend engineer already runs an OAuth authorization server for her MCP connector. Asked to let people log in with their Claude accounts, she can't tell which side issues identity and which side consumes it.

Signing in with Claude, a beta option for remote connectors with a Verified listing, uses OpenID Connect (OIDC). Anthropic is the OpenID provider, and her authorization server is the client. The OIDC sign-in runs inside the OAuth flow that connects Claude to her server, so there are two requests to keep apart:

* **Claude's request** goes to her authorization server and asks for access to the person's account.
* **Her sign-in request** goes from her authorization server to `auth.claude.com` and asks who the person is.

Her server therefore answers Claude in the outer flow and acts as the client in the inner one.